Starting a deferred tool call and giving interim news about it look like two different jobs, yet the Messages API handles both with one value. The application's immediate answer to a slow custom tool call can leave it unfinished, which turns it into an async call. A later answer for the same call can also leave it unfinished, which counts as a progress update. In both places the `tool_result` block includes `"status": "running"`, the field value used by async tools on Claude Opus 4.8 and newer models.